Paths for a single piece of environment work contain both `{environment_id}` and `{work_id}`, yet Anthropic's TypeScript SDK takes the work ID as the positional argument, in the form `(workID, { ...params })`. Four beta methods with this shape return `BetaSelfHostedWork`. They are `stop`, `ack`, `update` and `retrieve`, all on `client.beta.environments.work`.

```ts
// POST /v1/environments/{environment_id}/work/{work_id}/stop
client.beta.environments.work.stop(workID, { ...params })
// POST /v1/environments/{environment_id}/work/{work_id}/ack
client.beta.environments.work.ack(workID, { ...params })
// POST /v1/environments/{environment_id}/work/{work_id}
client.beta.environments.work.update(workID, { ...params })
// GET /v1/environments/{environment_id}/work/{work_id}
client.beta.environments.work.retrieve(workID, { ...params })
```